The Zoom Meeting SDK for Linux relies on two Linux components that the Zoom plugin's `meeting-sdk/linux` skill names in its SDK overview. A GLib event loop provides asynchronous event handling for the SDK's callbacks. PulseAudio integration supplies virtual audio devices, which serve bots running in headless environments where there is no graphical interface.